About one year from the CRD right-to-sue notice is the rough period for bringing a California FEHA lawsuit, with Gov. Code § 12965 cited as the rule to recompute against. One caution is attached: pre-amendment, older accrual rules may apply. The figure is meant only for spotting a due date that looks wrong, and it comes from the California plausibility-band file in legal-clinic, Anthropic's plugin for law school clinics.